**Filling in the blanks: values to gather before upgrading self-hosted Claude Managed Agents**

Several commands in an upgrade to release 0.20.0 contain values that depend on the deployment.

**Kubernetes backup: `<connection-string>` and `<old-version>`**

```bash
set -o pipefail
PGSSLMODE=require pg_dump -d '<connection-string>' -Fc \
 | age -r "$(cat cma-backup.agepub)" -o cma_server-<old-version>.dump.age
```

Open the server values file, `cma-server-values.yaml`, and copy `migrate.database.url`, falling back to `database.url` if the first is absent. Strip the password, which the command prompts for, and make any certificate path refer to a local copy. The version is the old release's number, found in the name of the archive that was installed. The file `cma-backup.agepub` is the public key that encrypts the dump.

**Kubernetes sandboxes: three values per environment**

```bash
helm upgrade cma kubernetes/chart --namespace cma -f cma-values.yaml --wait
```

The first `cma` is a Helm release name, the second is a namespace, and `cma-values.yaml` is a sandbox values file. List all three for every environment, because each is upgraded with its own command after the server chart's upgrade succeeds. Record the cluster version as well: GKE 1.36.3-gke.1767000 or later with sandboxes on the `v1alpha1` API uses GKE-version-specific steps in place of this command.

**Docker Compose switch: `<new-directory>`**

This value is the full path of the `compose` directory inside the new archive, and it appears twice. From the old Compose directory, the first command confirms that the new `.env` exists and then stops the old stack. Don't append `-v`, which deletes the database.

```bash
ls "<new-directory>/.env" && docker compose down
cd "<new-directory>" && docker compose up --build -d
```

The second command builds and starts the new stack and waits until the server is healthy. The database migration runs before the server starts.